**Reading a Claude Platform docs URL: what the path tells an administrator**

The URLs of Claude Platform's operations documentation follow a visible pattern. Among the OpenTelemetry and Admin API pages, the references sit under `/docs/en/api/`, and the other pages sit under `/docs/en/manage-claude/`.

OpenTelemetry shows the split clearly. Of its five pages, the overview, the SDK tracing page and the API tracing page are under `manage-claude`. The span reference and the telemetry destinations API reference are under `api`.

The destinations reference goes deeper, into `api/beta/organization`:

```
https://platform.claude.com/docs/en/api/beta/organization/telemetry_destinations.md
```

A telemetry destination is what an administrator adds to set up API tracing. This reference covers the requests for destinations and for their workspaces, and those requests include a test request in addition to create, list, update and delete. It also documents the response fields, among them `state` and `delivery_health`.

The Admin API, which handles organization management, divides the same way. Its documentation consists of a guide, a reference, and pages for workspaces, the Rate Limits API, WIF administration and the legacy Usage & Cost Reports. Only the reference is under `api`, at `https://platform.claude.com/docs/en/api/admin.md`, and it is the page that specifies endpoint parameters, responses and pagination.

A name can mislead where the directory does not. The page on WIF administration ends in `wif-admin-api.md`, yet it is filed under `manage-claude`: `https://platform.claude.com/docs/en/manage-claude/wif-admin-api.md`. It describes how to manage federation rules, federation issuers and service accounts.

As an exercise, place these two questions. How does an Admin API list paginate? That is in the Admin API reference. What is `delivery_health`? That is in the telemetry destinations reference.